Priya has just joined a plant operations team, and her manager has asked her to get familiar with the team's TDengine IDMP setup. She wants Claude to help her find out what exists there, see how it is structured, and carry out routine operations safely.

The Claude plugin marketplace lists a plugin made for this system, the IDMP Plugin. Its listing describes it as a "TDengine IDMP plugin with packaged skills for discovery, schema inspection, and safe operational workflows."

Those three purposes match Priya's three needs. Discovery covers finding what is there, schema inspection covers looking at its structure, and the operational workflows cover the routine work. The plugin delivers these as packaged skills, each devoted to one area of IDMP, such as dashboards or attributes. Priya gets it from the listing at claude.com/marketplace/plugins/idmp-plugin, which has an "Add to Claude" button.